Before shipping a prompt to production, the writers at an interactive-museum-guide company try it in the Claude Console's Playground, discuss it on their company claude.ai seats, and sometimes use personal Pro accounts. The lead developer assumes that the record of Anthropic staff views spans all of this.

It doesn't. Access Transparency, which writes an `anthropic_access` event to the Compliance API Activity Feed when Anthropic personnel view covered content, applies only to listed surfaces. The Playground in the Claude Console is not covered. Neither are Claude for Enterprise (claude.ai seats) and Claude for Work. The consumer plans Claude Free, Pro, Max and Ultra are not eligible. The guide's production traffic through the Claude API at `api.anthropic.com` is on a covered surface, so the developer should read the feed as a record of that traffic and not of the writers' drafting sessions.